**Self-test: reinstalling the Managed Agents sandbox chart for `v1beta1`**

These exercises cover self-hosted Claude Managed Agents on GKE, in an environment that still used Agent Sandbox `v1alpha1` when GKE removed that API.

**1. A teammate wants to tidy the `egress` settings in the sandbox values file during the reinstall. Should they?**
No. Old policies are not removed by a reinstall, so other `egress` and `gke` values must stay as they are. The file needs two things: `gke.sandboxAPIVersion` deleted if present, and any `image.tag` or `image.references` aligned with the server's release.

**2. An environment uses namespace `agents-staging`, Helm release `stg`, and `stg-values.yaml`. Write the commands.**
Run them from the top directory of the server's release archive:

```bash
kubectl -n agents-staging delete sandboxtemplates,sandboxwarmpools --all
kubectl -n agents-staging delete secret -l owner=helm,name=stg
helm install stg kubernetes/chart --namespace agents-staging -f stg-values.yaml --wait
kubectl -n agents-staging rollout restart deployment
```

The release name changes in the label selector as well, and the environment's usual `--set` options are added.

**3. When does `helm install` need `--server-side=false`?**
It needs the flag when both conditions hold: Helm 4 is in use, and the first install came from the archive's Kustomize overlay.

**4. What follows a successful reinstall?**
The move's owner-reference loop follows, which changes references from `agents.x-k8s.io/v1alpha1` to `agents.x-k8s.io/v1beta1`.

**5. In namespace `cma`, `kubectl -n cma get pvc` shows `workspace-alpha` and `workspace-beta`, but `kubectl -n cma get sandboxes` lists only `alpha`. What may be deleted?**
Only `workspace-beta` may go. A sandbox removed before the owner references were updated strands its volume like this. Deletion destroys the volume's files for good, so `workspace-alpha` must be left alone.